Fable batch prices come in two steps on Claude's Message Batches API, quoted per MTok (one million tokens). Claude Fable 5.2 is $4 / MTok for input and $20 / MTok for output, which doubles the $2 and $10 charged for Claude Opus 5.6. The earlier Claude Fable 5.1 and Claude Fable 5 are one step higher, at $5 / MTok for input and $25 / MTok for output.